**Total beginner here. I defined a weather tool in my Claude Messages API request. What does the reply look like when Claude wants to use it?**

A tool call arrives as a content block whose `type` is `tool_use`. It carries an `id` for that call, the `name` of the tool, and an `input` object with the arguments. The assistant's content is an array, and a `text` block can come before the call, as in this exchange with `claude-opus-5-6`:

```json
[
  {"type": "text", "text": "Let me check the weather."},
  {"type": "tool_use", "id": "toolu_abc123", "name": "get_weather", "input": {"location": "Paris"}}
]
```

Since text may sit first, find the call by its `type` instead of grabbing the first element. Keep the `id`, because the result you send back refers to it through `tool_use_id`.